**Three small irritations in the editor**

Yuto writes firmware in VS Code on a small laptop. He hits Escape out of habit and interrupts Claude mid-task. His own long message stays stuck in view and takes room from the reply. He also wants a say in when the indicator of context usage appears.

Claude Code 2.1.330 (November 20, 2026) added a VS Code setting for each:

- `claudeCode.escapeStopsClaude`: turn it off so that Escape does not stop Claude.
- `claudeCode.pinPrompt`: lets your message scroll away instead of staying pinned.
- `claudeCode.contextUsageThreshold`: sets when the context indicator shows.

For the Escape habit, Yuto's VS Code settings get this entry:

```json
{
  "claudeCode.escapeStopsClaude": false
}
```

All three settings belong to Claude Code in VS Code.